Priya maintains the database that tells a sales team which calls are happening. She needs to decide what steps sit between a notification arriving from Zoom and her records changing, and what repairs things when a step fails.

The Zoom plugin for Claude answers both in its High-Volume Meeting Platform architecture:

```text
Webhook Ingress
  -> Signature Verification
  -> Durable Queue
  -> Projection Workers
  -> Meeting State Store

Recovery
  -> Retry Workers
  -> Reconciliation Poller
  -> DLQ Replay
```

An incoming webhook is checked by Signature Verification, written to a Durable Queue, and processed by Projection Workers into the Meeting State Store. Recovery is a separate part with three components: Retry Workers, a Reconciliation Poller, and replay from the dead-letter queue (DLQ). In the plugin's fallbacks, the poller repairs the projection when lifecycle events are missing, and DLQ replay is used for a webhook processor outage.